Comparing effort levels on Claude Platform, where effort sets the tokens that Claude spends on a response, is supported on the following models:

- Fable: claude-fable-5-2, claude-fable-5-1, claude-fable-5
- Mythos: claude-mythos-5-2, claude-mythos-5-1, claude-mythos-5, claude-mythos-preview
- Opus: claude-opus-5-6, claude-opus-5-5, claude-opus-5, claude-opus-4-8, claude-opus-4-7, claude-opus-4-6, claude-opus-4-5-20251101
- Sonnet: claude-sonnet-5-6, claude-sonnet-5-5, claude-sonnet-5, claude-sonnet-4-6
- Haiku: claude-haiku-5-5

The levels on offer differ by model, so a comparison leaves out any level that the model lacks.